**Q: We're thinking of hooking our monitoring tool up to Anthropic's Engineering plugin. What would that add to a `/debug` session?**

If a monitoring tool is connected, the `/debug` skill tells Claude to pull logs, error rates, and metrics from around the time of the issue. It also tells Claude to show recent deploys and config changes that may correlate with the problem. The skill file in the knowledge-work-plugins repository refers to this tool by the placeholder `~~monitoring` and points to CONNECTORS.md for unfamiliar placeholders or for checking which tools are connected. These instructions apply only when the connection exists. The plugin's commands also work standalone, using code, descriptions, or files that you supply.